A two-person team runs a bike-route planner and a repair-advice bot on the Claude API, billed through a Claude Console organization. One founder read that enterprises can label projects with cost codes and asks whether that would show what each app costs.

That labeling feature is project tags, which is in beta and is for Claude Enterprise organizations. It attaches a code such as `cost_code` set to `CC-4410` to a claude.ai project, so reports group Claude Enterprise usage and cost by that code. A Claude Console organization takes another route: the Usage and Cost Analytics API breaks cost down by workspace. If the route planner and the repair bot each run in their own workspace, a breakdown by workspace from that API gives the founders the per-app view they were after.